Not everyone who wants to use Claude needs to pay, since access without any subscription remains possible. The condition is where you are: customers must be physically located in a supported region, the same rule that governs Claude Pro. This no-cost option is the free version of Claude, and its users can later upgrade to Pro from Settings > Billing.